**Briefing: the code-loading pin in Claude Code's sec-default mod**

*Purpose.* Some environment variables cause a new process to load extra code. Claude Code's engine starts child processes, and one of them may be the command of a managed hook. The built-in sec-default mod therefore refuses a plugin that a person installed when it uses `$.env.set` to set or unset any of ten such variables.

| Kind | Variables |
| --- | --- |
| Loader | `LD_PRELOAD`, `LD_LIBRARY_PATH`, `LD_AUDIT`, `DYLD_INSERT_LIBRARIES`, `DYLD_LIBRARY_PATH`, `DYLD_FRAMEWORK_PATH` |
| Shell start file | `BASH_ENV`, `ENV`, `ZDOTDIR` |
| Runtime options | `NODE_OPTIONS` |

*Reach.* The mod's README notes that each variable affects some children and not all of them. `BASH_ENV` reaches a non-interactive bash, `ENV` reaches an interactive shell running in sh mode, and `NODE_OPTIONS` reaches a Node child. For protected binaries, macOS drops the `DYLD_` names.

*Limits.* In the README's words, "That pin is a list, not a boundary." A person's plugin has other roads for starting a process as that person, and variables off the list, such as `PATH` and the home variables, steer a child as well. The pin stops an organization's hook commands and tools from being re-pointed by accident or by a careless plugin. It does not stop a hostile plugin.

*Unpinned variables.* When managed `env` does not set a variable and the variable is not one of sec-default's pinned names, a person's plugin is free to write it. Children that the engine starts after the write, such as Bash, an MCP server, `$.process.run` or the person's own hook, begin from the environment as written.